The developer of a remote music-lesson app on the Zoom Video SDK for Windows notices that students switch their cameras on and off throughout a lesson. She wants frame capture to follow each person's camera automatically.

The Raw Video Capture example in the partner-built Zoom plugin (Anthropic's knowledge-work-plugins repository) does this per user from `onUserVideoStatusChanged`, a callback in an `IZoomVideoSDKDelegate`. For each user in the list, it reads the video status. When `status.isOn` is true and the user is not already being captured, it starts capture. When video is off, it stops capture. `m_captures` is a map of users to their capture objects, and `StartCapture` and `StopCapture` are the example's own helpers.

```cpp
ZoomVideoSDKVideoStatus status = user->GetVideoPipe()->getVideoStatus();
if (status.isOn) {
    if (m_captures.find(user) == m_captures.end()) {
        StartCapture(user);
    }
} else {
    StopCapture(user);
}
```